**Seeing which MCP servers a held reload would change (TypeScript Agent SDK)**

When `reloadPlugins({ holdOnCacheImpact: true })` declines to apply a reload, the TypeScript Agent SDK (v0.3.268 or later) tells you which plugin MCP servers would be registered or dropped. They are listed as scoped `plugin:<plugin>:<server>` names in `mcp_servers_added` and `mcp_servers_removed`, two arrays under `cache_impact`. That object exists only when `held` is `true`. Plugin authors write these names, so run validation on them before display.

```typescript
// q is the Query object that query() returned
const result = await q.reloadPlugins({ holdOnCacheImpact: true });
const added = result.cache_impact?.mcp_servers_added;
```